**Q: Quick one: how do I tell from a Bedrock Converse response that Claude wants a tool rather than just answering?**

Look at `stopReason`, a top-level field in Claude's response from the Amazon Bedrock Converse API. A value of `"tool_use"` means Claude wants to call a tool instead of only giving a text reply.

Treat that value as your cue to act. Extract the tool information from the `toolUse` content part, which holds `toolUseId`, `name` and `input`, and then execute the function Claude asked for. Text in the message doesn't rule out a tool call, because a tool request comes as an assistant message with a text part, such as a short explanation, next to the `toolUse` part.